# How to Start and Use /incident-response

The incident-response skill belongs to the Engineering plugin in Anthropic's anthropics/knowledge-work-plugins repository on GitHub, and it follows an incident from detection through a blameless postmortem.

**1. Install the plugin.**

```bash
claude plugin marketplace add anthropics/knowledge-work-plugins
claude plugin install engineering@knowledge-work-plugins
```

**2. Trigger the skill.** Saying "we have an incident" or "production is down" triggers it. So does an alert that needs a severity assessment, a status update in the middle of an incident, or the writing of a blameless postmortem after resolution. Its argument is an incident description or an alert.

**3. Pick a mode.** Three are available:

```
/incident-response new [description]     # Start a new incident
/incident-response update [status]       # Post a status update
/incident-response postmortem            # Generate postmortem from incident data
```

When you give no mode, the skill instructs Claude to ask what phase the incident is in.

**4. Check which tools are connected.** The skill refers to connected tools by placeholders that begin with `~~`, and it points to CONNECTORS.md for unfamiliar placeholders. Each of the following applies only if that tool is connected:

- With `~~monitoring`, the skill pulls alert details and metrics and shows graphs of the affected metrics.
- With `~~incident management`, it creates or updates the incident in PagerDuty/Opsgenie and pages on-call responders.
- With `~~chat`, it posts status updates to the incident channel and creates a war room channel.

The plugin's README says that its commands work standalone, from pasted code, a description of your system or uploaded files, and do more with MCP connectors.